`state.disabled.reason` is a read-only nested attribute of the `anthropic_telemetry_destination` data source in Anthropic's Terraform provider. For a disabled OpenTelemetry destination, it says whether a caller or the API did the disabling, and when it was the API, it says why. The attribute has four nested options: `caller`, `invalid_address`, `redirect` and `sustained_failure`.